A developer at a veterinary clinic is drafting appointment-reminder texts with Claude from the command line. Her browser sign-in works, but she would like her terminal commands to use a plain secret string like the one her backend code has.

The `ant` CLI, Claude Platform's command-line tool, supports this. Besides the browser sign-in from `ant auth login`, it reads an API key from the `ANTHROPIC_API_KEY` environment variable. She creates a key in the Claude Console at https://platform.claude.com/keys/api-keys. The key looks like `sk-ant-api03-...`, and she exports it:

```bash
export ANTHROPIC_API_KEY=sk-ant-api03-...
ant models list
```

While the variable is set, it takes precedence over her active profile (the stored sign-in that commands use when they name none), so API requests use the key. If the key is a personal or service account key scoped to the organization, she also has to specify a workspace.